**Plan: give Claude Fable 5.2 codebase ownership for better design, then add a no-refactoring rule as a guardrail. Best of both?**

The guardrail won't hold reliably. Anthropic tested the sentence "You are the owner and long-term maintainer of this codebase, and its design is up to you." with the rule "No drive-by refactors, renames or cleanups" placed earlier in the same prompt. Claude Fable 5.2 still consolidated duplicated code in more than half of the runs, so the scope rule did not cancel the ownership sentence. Decide which outcome you want. Where the code belongs to the user and they want it changed as little as possible, leave the ownership sentence out entirely instead of trying to offset it.